The Intralinks DealCentre AI MCP server, which connects Claude to a user's deals on the Intralinks DealCentre AI platform, supports creating document requests, which its Claude marketplace listing abbreviates as DRLs. Their purpose is to chase down materials that are missing and still have to come from counterparties. This is one of the server's transaction-management capabilities.